To see every Claude API call from a Rust program as its own OpenTelemetry span, enable `opentelemetry-0_33` on Anthropic's `anthropic` crate, which is in public beta. A different need, moving the SDK's `Timestamp` and `Date` values to and from a date-time library's types, is met by one feature per library: projects built on the time crate use `time-0_3`, and those built on jiff use `jiff-0_2`.

```sh
cargo add anthropic --features time-0_3
```